**We want to keep EFS data in our own S3 bucket, and I read that this needs Anthropic Human Review to be off. Do we have to request that ability separately?**

It comes with the terms. Once your organization accepts the terms for Enterprise Frontier Safeguards (EFS, in beta), an Organization Admin is able to turn off Anthropic Human Review. Acceptance is what enables the change, and the Organization Admin is the role that can make it.

You read correctly about the bucket: on Claude Platform on AWS, customer-owned storage needs Anthropic Human Review off. The consequence is that people at your organization must review Safety Cases, so line up your reviewers as part of planning the setup.